# How to Log One Outcome per Workflow Run in Python

Reporting jobs often want a single outcome line for each dynamic workflow run in Claude Managed Agents (beta). Two events can carry error details, so the logic has to avoid double counting.

**Step 1: write the outcome on `workflow_run.status_ended`.** No status event for that run comes after it. It carries `workflow_run_id` and `result`, a union on `type`: `{"type": "completed"}`, `{"type": "stopped"}`, or `{"type": "error", "error": {"type": ..., "message": ...}}`.

**Step 2: don't close a run on `workflow_run.error`.** When a run ends with `result.type: "error"`, this event precedes `status_ended` and holds the same error. Keep the run tracked until the ending event comes.

**Step 3: log refused starts separately.** A start attempted at the limit of open runs (10 by default) is refused with `max_workflow_runs_error`. That type shows up only on `workflow_run.error`, with a `null` `workflow_run_id`, and never inside a `result`.

The function below takes an event's type and its payload as a dictionary:

```python
def outcome_line(event_type, payload):
    if event_type == "workflow_run.error":
        if payload["workflow_run_id"] is None:
            err = payload["error"]
            return f"no run created: {err['type']}: {err['message']}"
        return None  # keep tracking until status_ended

    if event_type == "workflow_run.status_ended":
        run_id, result = payload["workflow_run_id"], payload["result"]
        if result["type"] == "error":
            err = result["error"]
            return f"{run_id} failed: {err['type']}: {err['message']}"
        if result["type"] in ("completed", "stopped"):
            return f"{run_id} {result['type']}"
        return f"{run_id} ended some other way"

    return None
```

The code checks `result["type"]` first because only an `error` result has `result.error`, and `status_ended` has no top-level `error` field. The `message` in `result.error` is a short server-written sentence with no content from the run, so it is safe to log. The final fallback exists because new `result.type` values can be added.